A scope and an access policy on the Okta custom authorization server let a service app obtain tokens for Claude API Workload Identity Federation. At least one scope must exist that the app can request, for example `anthropic.access`. The access policy needs at least one rule that allows the app to request that scope. Okta rejects any `client_credentials` request that does not include a granted scope.